A contract that is finalized and ready to sign, a last check of entity names, exhibits and signature blocks before sending, or an e-signature envelope that needs signers arranged sequentially or in parallel: each of these is a stated trigger for one skill in Anthropic's legal plugin. That skill is signature-request, part of the Legal Productivity Plugin in the anthropics/knowledge-work-plugins repository on GitHub.